`max_list_cost.amount` is the amount of a Claude Managed Agents (beta) session budget, the cap on a session's spend, and its unit is cents. A value of `"25000"` therefore means $250.00 and not $25,000, and `"500"` means $5. In JSON, the amount for a $250.00 cap reads as follows (only the `amount` key of `max_list_cost` is shown):

```json
"amount": "25000"
```